# Worked example: giving an agent GitHub access on a self-hosted Claude Managed Agents server

A team runs self-hosted Claude Managed Agents on Docker Compose with the egress gateway on. The gateway is the proxy that sandboxes use to reach the internet, and it inserts real secrets in place of placeholders. The team wants agents to call the GitHub API through an environment variable credential named `GITHUB_TOKEN`.

**Allow the host on the server.** The Compose stack reads its host list from `CMA_EGRESS__ALLOWED_HOSTNAMES` in `.env`, with commas between hosts. The team adds `api.github.com` and applies the edit:

```bash
docker compose up -d
```

On Kubernetes, the host would go in `egress.allowed_hostnames`, followed by the procedure for applying a change to the settings file.

**Create the credential.** Its `networking` field (`Networking` in C# and Go) has the type `limited`, and `allowed_hosts` (`allowedHosts` in Java and PHP, `AllowedHosts` in C# and Go) lists `api.github.com`. The server requires every host there to be on its own list, which is why the host was added first.

**Test it.** The team creates a session with the credential's vault and asks the agent to run:

```bash
printenv GITHUB_TOKEN
curl -sS -H "Authorization: Bearer $GITHUB_TOKEN" https://api.github.com/user
```

The `printenv` output begins with `cma_ph_`, which marks a placeholder. The `curl` output is the profile of the GitHub account that owns the token, showing that the gateway substituted the real value.

**Test the boundary.** A request from the sandbox to a host missing from the list is refused by the gateway with `403`.